# Questions and answers on the Zoom plugin's Meeting SDK Android Guide

The Meeting SDK Android Guide belongs to the partner-built Zoom plugin for Claude in the GitHub repository anthropics/knowledge-work-plugins. It concerns use of the Zoom Meeting SDK (software development kit) in Android apps.

**In what order does the guide suggest doing the work?**
It lays out five stages. A developer starts by initializing and authenticating the SDK, then gets a first join to succeed in the default UI. Feature flags/settings and error handling come third. A move to custom UI is fourth, and only where control of the user experience is required. Observability completes the sequence.

**What should that final observability step watch?**
The guide names two things. One is meeting status, and the other is failures in SDK callbacks. Its exact wording is: "Add observability for meeting status and SDK callback failures."

**Are error handling and observability one step?**
No. The guide lists them separately: error handling arrives in step three, together with feature flags/settings, while observability is step five, with the conditional move to custom UI between them.

**What API reference material stands behind the guide?**
The guide describes an API reference snapshot that includes maps of classes, interfaces and functions. Those maps were taken from four named pages, `index.html`, `annotated.html`, `classes.html` and `files.html`, and from the pages matching `functions*`.